After an agent session finishes, its transcript does not go away by itself; someone has to delete it. That persistence comes with sessions being stateful resources in Claude Managed Agents (beta). For data-retention planning, treat the product as not eligible for ZDR, short for zero data retention, unless you run self-hosted Managed Agents under Legacy ZDR.